To open the Transactions tab of a TRES Finance ledger, a URL ends its path at `/ledger` and adds nothing further to the path. Any filters go after a `?` as query parameters, as in this link with two boolean filters:

```
https://<org-subdomain>.tres.finance/ledger?showSpam=true&missingFiat=true
```

The part before the question mark, `https://<org-subdomain>.tres.finance/ledger`, is always the base, with the organization's subdomain filled in. This rule comes from tres-ledger-link, the link-building skill of the TRES Finance plugin for Claude Code.